Jerome packages his company's Claude Code sign-in service in a minimal base image and runs it under an unprivileged account. The image has no home folder that the process can write to, and he is considering switching to root to get around that.

Root isn't needed, because the Claude apps gateway runs as any user. What it requires is a writable state directory, and minimal container images have no writable home to serve as one.

Jerome keeps the unprivileged account and sets the `CLAUDE_CONFIG_DIR` environment variable in the container to a path that the process can write to:

```bash
CLAUDE_CONFIG_DIR=/tmp/.claude
```

`/tmp/.claude` is one suitable example, and another path works for the Claude apps gateway as long as it is writable.